**Q: Access, vendors, storage, retention: which of these does the privacy-legal plugin ask about before drafting a PIA?**

All four. The pia-generation skill in Anthropic's claude-for-legal repository groups them as the "who and where" questions of its intake, which Claude puts to the product team before writing a Privacy Impact Assessment (PIA).

The first question is who inside the company can see the data, such as engineers, support or analysts. The second is whether third parties are involved, meaning vendors, partners or analytics providers. The third covers where the data is stored, in which region, and whether on new or existing infrastructure. The last asks how long it is kept, in the skill's words: "Is there a deletion schedule or does it live forever?"